**Getting the async tool tutorial program in your language**

Async tools let an application on the Claude Messages API answer a slow tool call with a `"running"` result and deliver the outcome when the work ends. A working loop for the feature doesn't have to be written from nothing. The docs tutorial "Build an async tool loop" provides one in eight languages.

1. **Select the language.** For anything other than Python, append `?sdk_languages=<name>` to the tutorial's URL:

| Language | `<name>` |
| --- | --- |
| TypeScript | `typescript` |
| C# | `csharp` |
| Go | `go` |
| Java | `java` |
| PHP | `php` |
| Ruby | `ruby` |
| Rust | `rust` |

A PHP developer, for instance, ends the URL with `?sdk_languages=php`.

2. **Copy the code exactly.** If a fetch tool retrieves the page and that tool summarizes, ask it for the code word for word.

3. **Assemble one file.** The program is split into five parts. All five belong in the same file, in the order given.

4. **List what is missing.** Every language version is short for the same reasons as the sample Python async tool loop. None sends progress updates, accepts more than the opening user message, or recovers when a request fails after the SDK's retries. None has the cases for server tools, the MCP connector or programmatic tool calling, and none sets options such as `thinking` or `fallbacks`. Switching to another language's version supplies none of these, so mark the ones that your application needs and plan to write them.

If the fetch fails or returns no program in your language, adapt the sample Python loop instead.